**Q: On Anthropic's tougher red-team test for Claude in Chrome, how did Opus 5 compare with Opus 4.5 when nothing else was protecting them?**

Anthropic reported the figures on August 26, 2026, from its newer prompt injection evaluation, which uses stronger attacks sourced by professional red-teamers. Before any additional safeguards, attacks that reached the model succeeded 17.6% of the time against Claude Opus 4.5 and 3.8% of the time against Claude Opus 5. Anthropic also gave a figure for the strongest safeguards available in November 2025: against Opus 4.5 running with probes, which scan web content for hidden malicious instructions, attacks succeeded 16.7% of the time. An attack "reaches" the model when the model sees it, which does not happen in every case.